**I'd rather not touch the port settings of our OpenTelemetry Collector, since other services already send to it. Any other way to get Claude API spans into it?**

Yes. Put a load balancer or a reverse proxy in front of the Collector, and give the Claude API that HTTPS address as the telemetry destination, meaning the endpoint where it sends spans.

The mismatch comes from the Collector's defaults. Its OTLP/HTTP receiver listens on port 4318 out of the box, while a Claude API destination must be an OTLP/HTTP endpoint at an HTTPS URL on port 443 that accepts protobuf encoding. There are two ways to close that gap: set the receiver to accept HTTPS on port 443, or front it with a load balancer or reverse proxy. The second option fits your case.